# How to Manage a Claude Cowork Task from First Message to Deletion

Claude Cowork lets people on paid Claude plans (Pro, Max, Ultra, Team and Enterprise) delegate multi-step work to Claude. These steps follow one task through its life.

1. **Identify your interface.** If the message box offers "Chat" and "Cowork", select "Cowork". If those options are gone, you are on the new Claude experience that merges chat and Cowork. That experience is rolling out to Pro, Max and Ultra, and it reaches Team (in beta) and Enterprise plans where **Chat and Cowork unified** is turned on.

2. **Consider a project.** When the task relates to others, group them in a project, a persistent workspace that keeps its own files, links, context, instructions and memory.

3. **Settle memory before typing.** A cloud session draws on what Claude remembers from your chats and passes what comes up back to chat. To run this one task without memory, switch "Memory" off in the "+" menu prior to the first message. You can't change this after the task has started.

4. **Revise drafts in place.** For a Markdown document that Claude has drafted, highlight the passage, click "Edit with Claude" and type what should change. The edit lands where you marked it, with no description of the location needed in the task thread.

5. **Delete the task when you no longer want it.** This works at any time. Click "⋮" beside the task and choose "Delete", or select tasks in your Tasks list and click the trash icon. The task vanishes from your task history immediately, and Anthropic's backend storage systems delete it within 30 days.